**Q: Code review question. A new module starts with `import httpx` and builds limits and a transport to pass to the Anthropic client. We're on SDK 1.x. Approve?**

Request a change. From version 1.0, the `anthropic` Python SDK is built on `httpx2`, and code that imports the HTTP library itself should use this line:

```python
import httpx2 as httpx
```

With the alias, the name `httpx` in that module refers to the `httpx2` package. Under the original import, the objects come from the `httpx` package, and anything of that kind (`httpx.Timeout`, `httpx.Client`, transports, limits) is rejected or fails at request time. Because the failure can wait until a request is sent, a client that constructs without error doesn't prove the import is right.